Hana administers a HIPAA-ready API organization on Claude Platform for a scheduling startup that has signed Anthropic's Business Associate Agreement (BAA). One of her developers wants Claude to call tools on another vendor's server, tried it, and reports that it works. He takes that as proof it falls under the agreement.

The feature he used is External MCP, and working is not the same as being covered. External MCP is available to use on a HIPAA-ready API organization, but sending data to third parties through it isn't covered under Anthropic's BAA. Responsibility sits with administrators like Hana: those who enable it must ensure that their workforce uses it in compliance with applicable legal obligations. This differs from features such as the Batch API or Web Fetch, which are uncovered and also inaccessible to HIPAA-ready API users.